**If I remove a plugin my admin pushed automatically, won't it just reinstall itself? I'm on Claude Desktop with Claude for Government and it's one I never use.**

No. A plugin you remove stays removed on that device, and this holds even for plugins your administrators set to install automatically.

To do it, go to **Plugins** in the sidebar and open the installed plugin. That view shows what the plugin provides and lets you turn it on or off or remove it. If you only want it out of the way for now, switching it off is the lighter option. Keep in mind that removal is described per device: it applies to the machine where you removed the plugin.